Sasha Chen's teammate says that a linting bot left feedback on her pull request, yet Claude hasn't reacted to it. In her Claude Code session she spots this line:

```
1 comment not read (no write access, or a bot that you haven't named)
```

It comes from the watch, the follow-up work that Claude does on a pull request after `/ship` or `/steward`. Claude skipped that comment. The message includes a link, so Sasha opens it and reads the feedback herself. If she agrees with the suggestion, she tells Claude what to change.

For a bot whose comments she wants Claude to read, she adds it as a review bot. A human reviewer in a private bitbucket.org or Azure DevOps repository is handled similarly: she adds that reviewer so that Claude reads their comments.